The email error that Claude may show when a person creates a new account after deletion names two possible conditions for the address. The first is that the email is associated with an existing account. The second is that the email is associated with an account that was active within the last 30 days. The message joins the two with "either" and "or", and its text does not say which one applies to the person reading it.